# Decision guide: Claude Cookbook recipes for cost, speed, length and customization

The Claude Cookbook is Anthropic's collection of worked recipes for building with Claude. Four of its 2024 recipes address different limits that a Claude API application can meet.

**You have a large volume of requests and can wait for the results.** Use the Message Batches API. It processes Claude requests asynchronously, and the recipe "Batch processing with Message Batches API" (October 2024) gives the cost reduction as 50%.

**Your requests keep repeating the same context.** Use prompt caching, which caches prompt context so that it can be reused. The August 2024 recipe "Prompt caching through the Claude API" names two benefits: cost savings and faster responses. Both features lower cost, but only the caching recipe lists faster responses as a goal.

**The response you need is longer than `max_tokens` allows.** The May 2024 tutorial "Sampling responses from Claude beyond the max tokens limit" generated longer output with a prefill technique and message continuation. Prefill means supplying text that the model's reply continues from.

**You want a model tuned for a custom task.** "Finetuning Claude 3 Haiku on Bedrock" (August 2024) is a step-by-step guide. It was written for one older model, Claude 3 Haiku, on one platform, Amazon Bedrock.

| Need | Technique | Recipe date |
|---|---|---|
| High volume, asynchronous, 50% cost reduction | Message Batches API | October 2024 |
| Reused context, savings and speed | Prompt caching | August 2024 |
| Output beyond `max_tokens` | Prefill with message continuation | May 2024 |
| Custom tasks on Claude 3 Haiku | Finetuning on Amazon Bedrock | August 2024 |